Some capabilities are usable before they join the standard Claude API, among them experimental features and new things that models can do. Letting a customer pay for your product's Claude usage from their own Claude organization is a beta feature of this kind, named Linked billing and delivered through Claude Platform OAuth. The mechanism that opens such early access is the beta header. For Linked billing its value is `user-profiles-billing-2026-10-01`, needed just when a request sends `billing_policy`.